# Decision guide: where to place each Claude Code `allowManaged*Only` lock

A machine can receive Claude Code managed settings from several admin sources: the managed settings file, an OS policy, and the remote managed settings of a Claude apps gateway. The highest-priority one is the winning source. Whether a lock works from a lower position depends on the lock.

| Lock or effect | Works from below the winner by default? |
| :- | :- |
| `allowManagedDomainsOnly` | Yes |
| `allowManagedReadPathsOnly` | Yes |
| `allowManagedPermissionRulesOnly`, blocking parent-supplied allow rules and `additionalDirectories` | Yes |
| `allowManagedPermissionRulesOnly`, effect on the developer's own rules | No |
| `allowManagedMcpServersOnly` | Yes, on v2.1.273 or later |
| `allowManagedHooksOnly` | No |

"Parent-supplied" refers to settings passed by the application that launches Claude Code.

**Do your clients sign in to the gateway?** Then for most keys the gateway's settings outrank both the OS policy and the file. Repeat the locks, their allowlists, and `parentSettingsBehavior: "merge"` under the gateway policy's `cli` or `code` key, and keep the file deployed for clients that don't connect.

**Do several sources define `allowedMcpServers`?** On v2.1.273 or later, with the MCP lock on, the highest-priority admin source that has a list supplies the managed list.

**Have you opted in to merging with `managedSourcesBehavior`?** The two "No" rows stop depending on position, because Claude Code then applies, for every lock, the strictest value that any managed source sets.

**Does `policyHelper` supply your managed settings?** In that case only the helper's output counts when Claude Code reads the locks.